An inventory agent for a bicycle parts warehouse sometimes goes quiet with no reorder list. The developer's stopgap is to mark any short output as a failure, which also flags perfectly good brief answers.

The agent runs on Managed Agents (beta on the Claude API and Claude Platform on AWS), where a safety classifier can refuse a turn. A refused turn ends, the session goes idle, and a `session.status_idle` event appears in the session's stream. The turn counts as refused when either `stop_details.type` or `stop_reason.type` on that event is `"refusal"`.

This Python helper takes the event as a dictionary:

```python
def was_refused(event: dict) -> bool:
    reason = event.get("stop_reason") or {}
    details = event.get("stop_details") or {}
    return reason.get("type") == "refusal" or details.get("type") == "refusal"
```

One match is enough. The `or {}` matters because `stop_details` can be `null`, even on a refused turn.